The task board is a view in the visual dashboard of Anthropic's productivity plugin. It reads and writes the same `TASKS.md` file that the plugin's task-management skill uses, and it saves changes automatically. The board also watches for external changes, so it syncs when the file is edited via the CLI (command-line interface). Both tasks and sections can be reordered on the board by drag-and-drop.